**Q: My Claude research agent compacted its context and later couldn't recall a number from an appendix table it had read. Is that a bug?**

No, that loss is typical of compaction on the Claude API. Compaction replaces the older conversation with a model-generated summary once context crosses a token trigger. The summary usually keeps high-level facts central to the task, such as key figures the agent noted, identities and major comparisons. Obscure specifics, like one appendix table cell or a heterogeneity statistic, usually drop out.

A Claude Cookbook research-agent demo published in March 2026 checked a roughly 2,783-token summary for six details. All three high-level facts survived, including the median lifespan of C. elegans, while none of the three appendix values did. If certain details matter to you, name them in the `instructions` parameter of the `compact_20260112` edit.